One standup-summary agent serves a whole design agency, yet each person has their own Slack token. The developer's first sketch creates a separate agent per employee with the token baked in, which means a pile of near-identical definitions.

Claude Managed Agents (beta, under `client.beta()` in the Anthropic Java SDK) separates those concerns. An MCP server is a server at a URL that supplies tools. The agent only declares it and carries no authentication. Credentials for that URL go in a vault, a store of credentials, and the session attaches the vault.

```java
// On AgentCreateParams.builder(): no auth here
.addMcpServer(BetaManagedAgentsUrlMcpServerParams.builder()
    .name("slack")
    .url("https://mcp.slack.com/mcp")
    .build())

// On SessionCreateParams.builder(): the credentials
.addVaultId(vault.id())
```

She keeps a single agent, stores each employee's credential for `https://mcp.slack.com/mcp` in that person's vault, and attaches the matching vault when starting their session.